**Q: I've modeled in Pigment for years, and not every number should be summed. Does the Pigment plugin for Claude have anything for roll-ups like averages or last values?**

It does. The Pigment plugin in the Claude marketplace includes a skill named aggregating-view-data, which its listing classes as an execution skill. One case it is used for is a value that must roll up with something other than Sum, and the listing names five alternatives: average, min, max, count and last. The same skill applies when a Pigment View needs totals or subtotals. So a request to add subtotals to a View, or to have a value roll up by its average or its last value, falls under aggregating-view-data.